# Tool Families in the New Relic Connector for Claude, Compared

The tools in the marketplace listing of the New Relic connector for Claude can be sorted by the verb that begins each name.

| Prefix | Role | Tools |
|---|---|---|
| `analyze_` | Analysis | `analyze_deployment_impact`, `analyze_entity_logs`, `analyze_errors`, `analyze_github_newrelic_gaps`, `analyze_golden_metrics`, `analyze_kafka_metrics`, `analyze_service_dependencies`, `analyze_threads`, `analyze_trace_anomaly`, `analyze_transactions` |
| `get_` | Retrieval | `get_dashboard`, `get_distributed_trace_details`, `get_entity`, `get_log_statistics`, `get_metric_statistics`, `get_synthetic_check_statistics` |
| `list_` | Listing | `list_alert_conditions`, `list_alert_policies`, `list_available_new_relic_accounts`, `list_change_events` |
| `generate_` | Reports | `generate_alert_insights_report`, `generate_user_impact_report` |
| `execute_` | Querying | `execute_nrql_query` |
| `convert_` | Utility | `convert_time_period_to_epoch_ms` |

## Reading across the families

Several subjects appear in more than one family. Logs are covered by `get_log_statistics` on the retrieval side and by `analyze_entity_logs` on the analysis side. Traces have `get_distributed_trace_details` and `analyze_trace_anomaly`. Metrics have `get_metric_statistics` along with `analyze_golden_metrics` and `analyze_kafka_metrics`. Alerts span listing and reporting, through `list_alert_policies`, `list_alert_conditions` and `generate_alert_insights_report`.

Two families in the table hold a single tool. The first, `execute_nrql_query`, runs queries written in NRQL, the query language of New Relic. The second, `convert_time_period_to_epoch_ms`, is a utility whose name describes converting a time period to epoch milliseconds.

## A condition on availability

The listing attaches an extra prerequisite to one group: the AI analysis tools need the Advanced Compute add-on from New Relic. A team planning to rely on them has to hold that add-on as well as a New Relic account.